**`try`/`except`/`else` in the `content_block_stop` handler (Python)**

`try`/`except`/`else` structures the final step of manual tool input accumulation in the Anthropic Python SDK. Here `stream` comes from `client.messages.stream(...)`, and `tool_inputs` maps each block index to its joined fragments:

```python
for event in stream:
    match event.type:
        case "content_block_start" if event.content_block.type == "tool_use":
            tool_inputs[event.index] = ""
        case "content_block_delta" if event.delta.type == "input_json_delta":
            tool_inputs[event.index] += event.delta.partial_json
        case "content_block_stop" if event.index in tool_inputs:
            raw_input = tool_inputs[event.index]
            try:
                parsed = json.loads(raw_input)
            except json.JSONDecodeError:
                print(f"Invalid tool input: {raw_input}")
            else:
                print(f"Tool input: {parsed}")
```

The `try` clause attempts the parse, `except` treats the raw string as invalid tool input, which Claude's fine-grained tool streaming can produce, and `else` works with the parsed value.